**What happens to the usage credits I bought if I cancel my Claude plan?**

*I purchased usage credits on top of my Claude Ultra plan and still have a balance left. I figured cancelling would send that money back to me. Is that right?*

It won't. Cancelling a Claude Pro, Max, or Ultra subscription doesn't refund any usage credits you've purchased. The balance isn't removed by the cancellation and stays on your account, but usage credits can only be used with an active paid plan. Your Ultra plan remains usable until the end of the current billing period, so you can still spend the credits during that time. Once you no longer have an active paid plan, you can't use the balance.